# Draft review: an internal wiki entry on retention for Claude in Microsoft Foundry

An engineer drafted four sentences for a team wiki about calling Claude through Microsoft Foundry. Each is quoted below with the reviewer's comment. Legacy ZDR stands for legacy zero data retention.

> "Retention is one company-wide setting that we manage ourselves."

Anthropic does the configuring, and it configures what it retains from Foundry calls separately for each Azure subscription. Rewrite this per subscription, and tell readers that either the Anthropic account team or the Microsoft seller can take questions about a subscription's settings.

> "Once Legacy ZDR is on, every feature is covered."

Too broad. Coverage follows Anthropic's feature eligibility table: a feature is covered if that table marks it as eligible. Legacy ZDR also has stated exclusions, which the entry should tell readers to check.

> "Anything marked eligible can be used on Foundry."

Eligibility and availability are different checks. The eligibility table says what Legacy ZDR covers. To learn which of those features Microsoft Foundry offers, consult the feature support list for Claude in Microsoft Foundry.

> "Model calls from our self-hosted Claude Managed Agents server are never covered by Legacy ZDR."

Incorrect. Those model calls are treated like other Foundry calls, as long as Legacy ZDR is enabled for the Azure subscription holding the Foundry resource. Suggested wording: "If the subscription that holds our Foundry resource has Legacy ZDR enabled, the server's model calls are covered in the same way as our other Foundry calls."